Characters, not tokens, are the unit when the Claude Cookbook reports a line such as "Thinking summary returned: 457 characters" for an extended thinking request to Claude Sonnet 5.5. To get that figure from a Claude Messages API response in Python, go through `response.content`, keep the blocks whose `type` is `"thinking"`, and add up the string length of each one's `thinking` field. The request must set `"display": "summarized"`, since the default `"omitted"` leaves that field empty.

```python
summary_chars = sum(
    len(block.thinking) for block in response.content if block.type == "thinking"
)
print(f"Thinking summary returned: {summary_chars} characters")
```